To build a dropdown for an internal spending tool, a developer at a drone-mapping firm pulls every service account from the Admin API. A colleague reports that one account seen in the Claude Console's usage filter never appears in the dropdown.

The missing account belongs to Claude Managed Agents (beta). Anthropic creates one such service account, with an ID like `svac_...`, in each workspace where sessions run. It isn't listed with the service accounts that you create, and the Admin API's service account endpoints don't return it.

It is visible on the Console's **Usage** page. The **Account** filter lists it by its ID, and setting **Group by** to **API key** labels its usage **Managed Agents**. Sessions started with a workspace key or by a deployment are reported under it, so the developer copies each workspace's ID from the filter and adds it to the dropdown by hand.